Unrestricted file reach on a self-hosted Claude Managed Agents server belongs to two parties. One is a group of people, the administrators. The other is a credential, the server API key, and calls made with it reach every file that the preview Files API holds, with no limit to one person's uploads or readable sessions. Those limits apply to people in the `developer` or `user` role. Anyone deciding where to use the server API key should count on it having an administrator's reach over files.